The display name of the service account that an Anthropic federation rule mints tokens for can be read from the rule's Terraform resource, as it stands at read time. The Anthropic Terraform provider exposes it on `anthropic_federation_rule` as `service_account_name`, nested under `target.service_account`. This String attribute is read-only, and writes ignore it, so it plays no part in selecting the service account.